A retail chain's identity admin, Sam, gets Claude login complaints on Monday and has to decide where to spend the morning: on company-wide settings or on individual accounts. The chain is on an Enterprise plan, and Google Workspace both provisions seats through SCIM and handles SAML single sign-on.

Scope decides it. When SCIM and SSO send Claude different emails, Sam first counts who is affected. If most or all provisioned people share the same email format mismatch, the problem is a systemic attribute mapping issue, and the fix belongs in the identity provider's SCIM attribute mapping, here in Google Workspace. If only one or two people are affected, the issue is likely specific to those accounts, and Sam should open their profiles directly. The same triage works for a Console organization that uses SCIM provisioning.